**Q: We use Claude on Google Cloud, the Google managed option. Will the judge from the "Build a minimum viable eval" lesson work for us?**

It depends on your organization's policy. In the Claude Academy course "Introduction to Evals", the judge in the "Build a minimum viable eval" lesson runs on Claude Models on Google Cloud (Google managed) only if your organization's policy allows structured outputs. If the policy doesn't allow them, the judge won't run there, so check that policy before you try it. The course's code calls the Claude API, and a second limit applies to Google managed as well: the Batch API used in the "Evals in production" lesson isn't available on that platform.